Approving certain tools ahead of time is different from limiting an agent to those tools, and the Claude Agent SDK's pre-approval list does only the first. A developer who names `Read`, `Glob` and `Grep` has approved those three, but has not removed any other tool from the session, because unlisted tools remain available. In Python the list is written this way:

```python
options = ClaudeAgentOptions(
    allowed_tools=["Read", "Glob", "Grep"],
)
```

The Python name is `allowed_tools`, and TypeScript spells it `allowedTools`.